Whether a target company trades rich or cheap relative to its peers is easier to judge with quartiles than with a mean or median alone. The 25th percentile marks "discount" territory, the median shows the typical market valuation, and "premium" companies trade at the 75th percentile. That interpretation of quartile analysis is set out in comps-analysis, Anthropic's skill for comparable company spreadsheets in the market-researcher plugin of the financial-services repository.